**I'm writing error handling for plugin archive downloads. Are there endpoint-specific codes, and where do they show up in the response?**

Look at `error.details.error_code` in the response body. The Plugins API's Download Plugin Version Archive endpoint (`GET /v1/organizations/plugins/{plugin_id}/versions/{version}/content`, for Claude Enterprise organizations) can return three specific values there:

| `error_code` | HTTP status |
|---|---|
| `cmek_key_disabled` | 400 |
| `cmek_key_network_blocked` | 400 |
| `sandbox_egress_restricted` | 403 |

The two `cmek_key_` codes share status 400, so the status alone won't tell them apart. The endpoint can also return the Claude API's general HTTP errors, and your handler should cover those too.